**Where do I see which design systems the whole company gets in Claude? I'm a new Owner on a Team plan.**

Open Organization settings > Artifacts and look under Design systems. On Claude Team and Enterprise plans, that list shows every design system shared with everyone in your organization, along with its owner and when it was last updated. A design system captures colors, fonts, and components once so that Claude applies them to new decks and designs. Your users see these shared design systems when they start a new artifact, and the one set as the organization default is already selected for them.